**Is there a worked example for showing Claude's reasoning live in a UI?**

Yes. The Claude Platform thinking documentation has an example titled "Streaming thinking summaries". Thinking is the work Claude does before it answers, and this example displays a summary of that work as it arrives, followed by the answer. You can find it at https://platform.claude.com/docs/en/build-with-claude/thinking/examples/streaming-thinking-summaries.

Keep in mind what you would be putting on screen. The text in a thinking block is a summary that a different model writes from Claude's full thinking, keeping the key ideas. It is not the raw reasoning, and no value of the `display` setting returns the raw version.